Omar, who manages a small hotel, has just added a marketing data plugin to his chat assistant. He wants to ask about his website traffic, but he does not know how to hook up the account that holds those numbers.

With the Windsor.ai plugin from the Claude marketplace, connecting starts in the conversation. The listing's instruction is: "To add a source, ask Claude for the sign-in link." A source here means a service whose data the plugin can query, such as Google Analytics 4, Instagram or Shopify.

Omar can type something like, "Send me the sign-in link to add Google Analytics 4." Plan limits matter as he adds more: Windsor.ai's free forever plan covers 1 data source with no credit card, and further sources need a paid plan.